A policy owner worries that an agent could craft a URL that looks like a log entry and so keep a permission it never really used.

The openshell-policy reference in anthropics/claude-quickstarts plans for this. The agent chooses parts of each OpenShell log line: the binary's path, the host and the request path. These lines decide which rules `promote` keeps for a kind of agent and which ones `shrink` removes, so the collector counts a line as use only when all three conditions hold:

- It parses strictly in `shorthand.py`: one event, no control characters, exactly one policy token placed last, and no spaces or brackets where the agent's text goes.
- The rule it names belongs to that sandbox's current policy.
- For a connection, the binary is one that the rule lists.

Anything else is dropped and never counts as use.